Priya is wiring a research assistant into her startup's backend and wants to know what her code should expect once it has defined the agent on Anthropic's side. The call she needs is Create Agent in the Claude API's Managed Agents: `POST /v1/agents`. The endpoint is in beta, so every request must send this header:

```
anthropic-beta: managed-agents-2026-04-01
```

The response is a `BetaManagedAgentsAgent` object, recognizable by `type: "agent"`. It carries the agent's `id` and `name`, along with `description` and `system`. Its setup comes back in `model`, `tools`, `skills`, `mcp_servers` and `multiagent`. The `metadata` field is a map of strings, `execution_identity` names the principal for the agent's runs, and `created_at` and `archived_at` are timestamps. Priya can map these fields onto her own record and save the `id` next to it.